Rosa has been a veterinary receptionist for twenty years and has never typed a message to Claude. Her nephew suggested an online course about working with AI, but she fears it will assume experience she lacks and leave her stuck at the first activity.

Claude Academy's course "AI Fluency: Framework & Foundations" is open to people in her position. For learners who are new to Claude, Anthropic's AI assistant, each exercise comes with clear guidance to help them get started. Rosa's first step is to get access to a language model, which the course requires for practice. She can do that by visiting claude.ai and creating a free account, and she will not need a paid subscription to complete the activities.